Microsoft Purview sensitivity labels, also called MIP labels, appear in the Compliance API Activity Feed for uploaded files. When a member uploads a file to a chat or to a project, the feed shows that file's sensitivity labels. The feed is the record of activity across an organization and is queried at `GET /v1/compliance/activities`.